**On-call handoff: reading idle Managed Agents sessions on our self-hosted environment**

Notes for the next shift. Our Claude Managed Agents sessions run on a self-hosted environment, where our workers claim work items. Three things about `idle` sessions came up this week.

**An idle session with no error may still be a failure.** One session showed `stop_reason: requires_action` and had no error event in its history. The worker had claimed the work item and failed it on a memory-store mount error. The platform leaves such a session `idle` with that stop reason, which looks like the ordinary case of a call waiting on the client. Sending a `user.interrupt` event to `POST /v1/sessions/{id}/events` re-queued the work, and the next worker claim picked it up.

**Interrupting idle sessions in bulk accomplishes little.** Someone proposed a script that sends `user.interrupt` to every idle session. For a session that is already `idle`, the event normally does nothing. The failed work item described above is the exception, and it exists only on self-hosted environments. Target the interrupt at sessions that match that pattern.

**`end_turn` is not proof of completion.** Our drain loop, the code that reads a session's events until the turn ends, labeled a cancelled job as finished. A turn halted by `user.interrupt` ends with `stop_reason: end_turn`, exactly as a turn that completes unaided does, and there is no separate stop reason for interruptions. The loop cannot tell the two apart from `stop_reason`, so our code has to record each interrupt that it sends. If you interrupt a running session by hand, write it in the job log so that the result is not reported as complete.